**I'm reading Anthropic's 2026 State of AI Agents Report and I assumed the respondents were all from huge corporations. Is that right?**

No, the sample was broader than that. The survey behind The 2026 State of AI Agents Report, which Anthropic conducted with the research firm Material in late 2025, drew on organizations ranging from startups to large enterprises, and those organizations came from multiple sectors. By role, the respondents included engineering leaders, IT executives and technical decision-makers. Large enterprises were one end of the range, with startups at the other, among the over 500 technical leaders who took part.